**Briefing: Majority Rules and State Rules in bar-prep-questions**

*Subject.* How the `bar-prep-questions` skill, in the law-student plugin of Anthropic's claude-for-legal repository, handles subjects in which a state's rule can differ from the majority or Uniform Bar Exam (UBE) rule.

*Before the questions.* A step called the jurisdiction-rule gate comes into play when two things are true together. The student's jurisdiction must have a state-specific component, as with CA, LA, VA, the NY Law Exam or the FL state essay. The subject must also be one where majority and state rules part ways: Evidence, PR (professional responsibility), Civ Pro or Criminal. A California student drilling Evidence meets both conditions. Claude's instruction is then to ask which kind of session the student wants: UBE/majority-rule, state-specific or mixed. The skill states, "Do not silently default."

*While generating.* Questions are to be confined to subjects that the student's exam tests, with more weight on weak subjects. In a mixed session each question carries a label for its rule body, meaning the set of rules under which it should be answered. The labels take this form:

```
[UBE/majority]
[CA-specific]
[NY-specific]
```

*After each answer.* Claude is directed to give the reason the response was correct or incorrect and to watch for patterns among the misses. If the UBE/majority rule and the rule of the student's jurisdiction lead different ways on the point tested, the explanation must set out the split explicitly.